**The resolved-address check in srt and IPv6 forms that embed IPv4**

The resolved-address check in Anthropic Sandbox Runtime (srt), which drops denied addresses from an allowed hostname's DNS answer, judges several IPv6 forms by the IPv4 address inside them: IPv4-mapped, IPv4-compatible and IPv4-translated addresses, the NAT64 well-known prefix (`64:ff9b::/96`) and 6to4 (`2002::/16`). It does not decode the local-use NAT64 prefix `64:ff9b:1::/48` or network-specific prefixes, because RFC 6052 allows the IPv4 part in several positions. On such a network, list the prefix's translations of the denied ranges, for example `<prefix>::a00:0/104` for `10.0.0.0/8`.